During a design review, a product manager named Leila asks a simple question about the team's planned Zoom integration: will a person ever have to approve the app, or can it run with nobody present? The answer decides whether the designers need an approval step in the onboarding screens.

The OAuth flows guide in the Zoom plugin for Claude, found in anthropics/knowledge-work-plugins, sorts Zoom's four flows by exactly this question. Two-legged flows involve no user; the app acts on its own. Zoom's two-legged flows are Server-to-Server (S2S) OAuth and Chatbot. Three-legged flows involve a user who authorizes the app. Zoom's three-legged flows are User OAuth and Device Flow. If Leila's team chooses User OAuth or Device Flow, a person authorizes the app; with S2S OAuth or Chatbot, no user takes part.